**`user.message` events for a session on a `self_hosted` environment**

A `user.message` event carries a task to a Claude Managed Agents (beta) session. When the session's `environment_id` points at a `self_hosted` environment, the tool calls for that task run on an environment worker, a process on your own infrastructure. With the Python SDK, the session is created first and the event follows:

```python
client = anthropic.Anthropic()

session = client.beta.sessions.create(
    agent=agent_id,
    environment_id=environment_id,
)

client.beta.sessions.events.send(
    session.id,
    events=[
        {
            "type": "user.message",
            "content": [
                {"type": "text", "text": "List the files in your working directory."},
            ],
        },
    ],
)
```